A synthesizer firmware shop builds its internal utilities with Cargo. One engineer is planning a small program that tells Anthropic about the shop's S3 bucket and wants the dependency line right before writing any code.

That task goes through the Admin API, which registers, checks and attaches Amazon S3 buckets for customer-owned storage in Enterprise Frontier Safeguards (EFS, in beta). In the Anthropic Rust SDK, the Admin API methods are switched on by a Cargo feature named `admin`:

```bash
cargo add anthropic --features admin
```

With the feature enabled, the program authenticates like the other SDKs. It needs an access token with the `org:admin` scope from an admin-role account, placed in `ANTHROPIC_AUTH_TOKEN`, with `ANTHROPIC_API_KEY` unset. One Rust-specific detail matters for error handling: the error's text doesn't hold the response body, so a refusal's code comes from `error_code()` on the API error.